**Q: My plan for an Unreal app on the Zoom Meeting SDK is to authenticate first, before initializing anything, using a long-lived credential inside the app. Does that match the Zoom plugin's pattern?**

No, it differs on both points. In the Unreal join/start pattern from the partner-built Zoom plugin for Claude (anthropics/knowledge-work-plugins), the credential is a short-lived token or signature, and a backend provides it. The position is also fixed. Authentication is step two of four: the context of the wrapper SDK, the layer Unreal code uses to reach the Meeting SDK, is initialized first. Once authentication is done, join or start is triggered through the wrapper API.